`tres-data-collection-commit`, part of the TRES Finance plugin for Claude Code, triggers on-chain data collection in TRES, an operation that TRES calls a "Commit". It applies to wallets that are already onboarded, and it pulls balances, syncs wallets and refreshes on-chain data. Within the onboarding flow its place is after `tres-wallets-upload` and before `tres-asset-balance-validation`.